A matching job at a wine-distribution software company prints "yes" or "no" per client and then deletes its inputs. The developer treats a "yes" as the end of the work.

The job compares end customers (client companies) with Anthropic's eligibility list for zero data retention (ZDR), and it should keep three things for each one: the list version's ID (it starts with `elst_`), the date, and the result. The ID is needed later to mark an eligible end customer.

A match alone doesn't turn on ZDR. The company also marks the end customer as eligible, which requires a user profile for them, and separates their traffic from that of ineligible end customers on the models that its Platform Zero Data Retention terms cover. The end customer doesn't have to do anything.